An operations manager at an advisory practice is drawing up a list of the systems her team uses. For each one she notes whether it stores client information and whether a machine somewhere runs it. She reaches Claude for Financial Advisors, Anthropic's plugin for Claude Cowork, and does not know what to enter.

Anthropic's security policy for the anthropics/claude-for-financial-advisors repository states that the plugin "holds no client data and runs no server." Data flows instead through third-party connectors, the links to tools a firm already uses, and these are listed in the repository's README.md. The README describes the plugin as a set of skills written as plain instructions in Markdown and JSON, and says that when an advisor runs a skill, Claude pulls what it needs from the connected third-party systems. To see where the data travels, the manager checks the connectors listed in README.md.